After a quarter in which her team signed off on several AI tools, a privacy counsel at a retail chain worries that some approvals quietly disagree with the written AI policy. She wants to know what kinds of mismatch an automated review would point out.

The ai-governance-legal plugin in the GitHub repository anthropics/claude-for-legal includes a policy-monitor skill whose sweep mode reads saved AI Impact Assessments (AIAs). While reading them, the skill has Claude flag four things. The first is a use case missing from the registry, the list of approved, conditional and never use cases. The second is a use case approved with conditions that the policy doesn't reflect. The third is an added vendor that the policy doesn't cover. The fourth is an automated decision deployed where the policy implies human oversight.

Each flagged item is then assessed as a REQUIRED or an ADVISABLE policy update.